`evaluation/docs_evaluation_dataset.json` holds the evaluation data for the Claude Cookbook guide to retrieval augmented generation (RAG), published July 2, 2024. The dataset was generated synthetically and contains 100 samples. Every sample has three parts: a question, the documentation chunks that the retrieval system is expected to return for that question, and a correct answer. The guide loads it in Python:

```python
import json

with open("evaluation/docs_evaluation_dataset.json") as f:
    eval_data = json.load(f)
```